Auditing Playwright automated test code through TestDino's own tooling requires an explicit request from the user for a TestDino audit. Such a request is carried out with whichever audit tools the TestDino MCP server exposes, rather than as an ordinary review in chat. The skill that covers this case is called `testdino-audit`, and it ships with the TestDino plugin in the GitHub repository anthropics/claude-plugins-community. It is meant for that explicit request only.